**Rollbacks and refusal fallbacks leave Claude Opus 5.6 reasoning behind**

When you roll a Messages API conversation back to an older model, or retry a refused request on a fallback model, the model taking over continues without the reasoning Claude Opus 5.6 produced. No other model inherits it. Switch the conversation back later and the reasoning becomes usable once more, since Claude Opus 5.6 can still read the thinking blocks it wrote itself.